**Checking whether a BigQuery job has finished**

Whether a BigQuery job is `PENDING`, `RUNNING` or `DONE` is reported in the `status.state` field. The same response carries the error fields `status.errorResult` and `status.errors[]`, along with the job's `statistics`. A client obtains all four by sending `GET /projects/{p}/jobs/{jobId}`, where `{p}` is the project, with `location` as the request's parameter. The bigquery-api skill in Anthropic's claude-tag-plugins repository lists this polling call under the method name `jobs.get`.